Bike-share trip logs are what your mobility dashboard's agent mirrors from a city website. To be thorough, you planned a "still going" notice on every reply until a file lands, and for tiny files both a start and a finish notice together.

Neither fits the browser use tool (`browser_toolset_20260801`). The `state_changes` array in a `browser_state` block reports events; it isn't a running list of downloads in progress. Send each event a single time. A yearly log that takes several calls gets `download_started` once, no mention on the results in between, and `download_completed` or `download_failed` at the end.

A single block also holds at most one entry for each `download_id`, the identifier you assign. When a small station list begins and ends inside one call, report `download_completed` alone and omit `download_started`. On results with nothing to report, leave `state_changes` out, because an empty array is rejected.